`allowClaudeInChromeWithManagedMcp` lets Claude Code's built-in Claude in Chrome server run alongside `managed-mcp.json`, the file that gives an organization exclusive control over MCP servers. Without the setting, a user who could otherwise use Claude in Chrome finds that `claude --chrome` exits at startup, reporting that the organization's managed MCP configuration blocks it. The key counts only in managed settings on the device: an MDM profile, the HKLM registry, or `managed-settings.json`. Server-managed settings and user-writable sources are ignored for it.